A freelance contractor once watched a coding agent build for an hour on top of code that was already broken when the session began. He wants the breakage caught at the start. The example CLAUDE.md for Claude Code in Anthropic's repository anthropics/cwc-long-running-agents includes an opening check for this. After reading `PROGRESS.md`, the handoff note left by the previous session, Claude is told to run:

```bash
git log --oneline -10
```

That shows what was just committed. Claude is then to run the project's smoke test once, or `npm run build` / `npm test`. The stated purpose is "so you know you're starting from a working tree, not a broken handoff." The order is the handoff note first, the recent commits second and the single test or build run third.